As a technique, prompt engineering means writing the prompt so that it leads the model to the output you want, and with Claude it is how response length gets adjusted. Claude Sonnet 5.6 and the other current Claude models give engaging responses, which some applications find longer than they need. A developer building a command-line helper on the Claude API, for example, might state in the prompt that each answer should be a single short paragraph. That instruction guides the model toward the shorter length the tool calls for.